Session-start scanning is how Claude Managed Agents (beta) finds repository skills, the skill folders under `.claude/skills` at the root of a GitHub repository mounted through a `github_repository` resource. The scan happens a single time, as the session begins, and its result holds for the life of that session. Commits that land afterward do not change the skills that the agent has. Getting revised skills to the agent takes a new session, which performs its own scan. This applies to cloud sandboxes only, since self-hosted sandboxes cannot mount a `github_repository` resource.